An architect builds a drawing-review agent from the firm's tablet app, then opens the firm's browser tool with the same Microsoft account and finds her list of agents empty.

The firm runs a self-hosted Claude Managed Agents server with single sign-on through Microsoft Entra ID. Entra ID gives a person a different `sub` claim in each client application, so with the default settings the server records one person as several creators. Callers with the `developer` or `user` role see only what they created, which explains the empty list.

To have each person recorded as one creator, add this line to the Entra ID issuer entry under `auth.issuers` in the settings file, so that the server identifies people by the `oid` claim:

```yaml
subject_claim: oid
```